**What permission relay covers in Claude Code**

Permission relay, the Claude Code channel feature that forwards approval prompts to a remote device, handles tool-use approvals such as `Bash`, `Write`, and `Edit`. Two kinds of dialog are excluded: project trust dialogs and MCP server consent dialogs. Neither one is relayed, and both appear only in the local terminal. A channel is an MCP server that pushes events into a Claude Code session, and channels are in research preview.